The lead-triage skill in Anthropic's Small Business plugin counts lead age, taken from the HubSpot field `createdate`, as part of its 0–25 urgency dimension. Leads that are 7–21 days old get +10, because the skill treats that range as the prime follow-up window. Leads under 7 days old get +5. Once a lead is more than 60 days old, its age works against it and the signal is −5.